**Q: Who actually approves a paused tool call in Claude Managed Agents? I set the `auto` permission policy from Java and figured the platform would sort approvals out on its own.**

Your code does. Under the `auto` permission policy (Java SDK 2.63.0 or later), a tool call can pause until it gets approval, and the answer comes from the event loop that streams the session's events. That loop therefore needs a branch for paused calls.

Two rules govern what it sends back. If no person is watching the run, the reply is `deny`. And in any setup, never write a loop that replies `allow` to every paused call.